**Searching the `anthropic` crate for `BetaMessageCreateParams` finds nothing. What do I pass to `client.beta().messages().create()`?**

Pass a `MessageCreateParams`, imported from the beta module. The Claude API Rust SDK (in beta) defines that name twice, once in `anthropic::types::messages` and once in `anthropic::types::beta::messages`. Most types in the beta module carry a `Beta` prefix, but this one is an exception, so only the import path tells the two apart. Calls on `client.beta().messages()` need the beta version, with messages built from `BetaMessageParam`:

```rust
use anthropic::types::beta::messages::{BetaFallbacksParam, BetaMessageParam, MessageCreateParams};

let params = MessageCreateParams::new("claude-opus-5-6", [BetaMessageParam::user("Hello")], 16000);
```

If the file already imports `MessageCreateParams` from `types::messages`, switch that import to the beta path.